# Worked Example: Catching the Wrong Transcript

Before Claude may extract any metrics, the workflow of the earnings-analysis skill (earnings-reviewer plugin, Anthropic's financial-services repository) demands a date check. This hypothetical case runs through its five items.

- **Today's date written down:** October 29, 2024.
- **Earnings release within 3 months of today:** the Q3 2024 release is dated October 24, 2024, so it passes.
- **Transcript date matching the release date ±1 day:** the first search result is a call transcript labeled "Q2 2023," so it fails.
- **10-Q or 10-K for the same quarter as the release:** the 10-Q, the quarterly SEC filing, covers Q3 2024, so it passes.
- **All materials showing the same quarter:** the transcript differs from the other documents, so it fails.

The skill says to verify the date printed on any transcript before using it, and it calls grabbing an old transcript without checking the date a common mistake. A "Q2 2023" transcript paired with a "Q3 2024" release is, by the skill's own example, the wrong transcript.

Two of the workflow's seven red flags apply here: the transcript date does not match the release date, and the materials show different quarters. Had Claude accepted that top result unchecked, a third would apply, since taking the first result without verifying the date is also listed. The remaining four are not having searched for or accessed the materials, working from memory or training data, a release more than 90 days old, and being unable to state the exact release date. Any single flag means stop. A Q3 2024 transcript dated October 23, 24 or 25 would satisfy the ±1 day rule.